**Q: Users of our chat app can toggle "show reasoning" at any time. We use message threads in the Claude API. Will that toggle break a thread?**

It won't, as long as the toggle changes only `display`. For a message thread (the `thread` field), the `thinking` configuration is fixed, with two exceptions: `display` and `block_binding`. Switching `display` between `"summarized"` and `"omitted"` is allowed.

Don't build the toggle by changing `type`, for example from `"adaptive"` to `"disabled"`, because that part is fixed for the thread, as is `budget_tokens`. The other changeable field, `block_binding`, belongs to preserved thinking and needs the `thinking-binding-controls-2026-08-01` beta.